A library catalog service in Java sends patrons' questions to Claude Managed Agents as text blocks. After the upgrade to Java SDK v3 for Claude API version `2026-10-21`, its builder chains refer to `BetaManagedAgentsTextBlock.Type.TEXT`, which is gone.

In v3, a required field that can hold only one value is a `JsonValue` that the builder fills in, as the `type` of `TextBlockParam` already was. The fix is to delete the call:

```java
// Before
BetaManagedAgentsTextBlock block = BetaManagedAgentsTextBlock.builder()
    .type(BetaManagedAgentsTextBlock.Type.TEXT)
    .text("Hello Claude!")
    .build();

// After
BetaManagedAgentsTextBlock block = BetaManagedAgentsTextBlock.builder()
    .text("Hello Claude!")
    .build();
```

To find the remaining spots, look under `com.anthropic.models.beta`, where nearly all affected fields are the `type` of a class in `agents`, `deploymentruns`, `deployments`, `dreams`, `environments`, `memorystores`, `sessions`, `userprofiles`, or `vaults`. Optional fields keep their enum.